**Alternate Windows spellings in Claude Code deletion checks**

Windows can name one location in several ways, and Claude Code v2.1.292 or later accounts for some of them when it inspects `rm` and `rmdir`. `\\localhost\C$` and `\\?\C:\` are read as `C:\`. A short name like `C:\Users\LONGNA~1` is read as the home directory. A target like `'\\?\Volume{GUID}\work\build'` is flagged because a volume GUID hides which drive it belongs to. These forms join drive roots and their top-level directories, like `C:\` and `C:\Windows`, as critical paths, the directories Claude Code guards against removal.